Most of the matches from a first search of a ferry-timetable assistant point into a virtual environment folder and a copied-in third-party library. The developer, who is upgrading the `anthropic` Python SDK from 0.x to 1.x, wonders whether those files need fixing too.

They do not. Installed packages and vendored third-party code (outside libraries copied into the repository) are never edited in this upgrade. The inventory search, which lists every place the upgrade may touch, leaves out four kinds of location: virtualenvs, `.git`, build output and vendored code.

Literal strings are searched with ripgrep's `rg -n -F`. Here it is pointed at the project's own folders, so the excluded locations stay out of the results:

```bash
rg -n -F "with_raw_response" src/ tests/
```

The developer repeats this for each search string, keeps the hit list as a checklist, and reruns it after the edits.